`ant auth print-credentials --access-token` does more than display a stored value. Before this `ant` CLI command prints the active profile's Claude API access token, it refreshes the token in two situations: when the token has expired, and when it is near expiry. What gets printed in those cases is the refreshed token.

```bash
ant auth print-credentials --access-token
```